Platform support for Claude's OpenTelemetry API tracing is a shorter list than the one for the feature overall. API tracing, with or without SDK tracing beside it, is supported on the Claude API, Claude Platform on AWS, and Claude Models on Google Cloud (Anthropic managed). The OpenTelemetry feature as a whole is additionally listed as stable on Amazon Bedrock, Amazon Bedrock (bedrock-runtime), Claude Models on Google Cloud (Google managed), and Microsoft Foundry, and none of those four is listed for API tracing.